Do client settings such as retries carry over when Go code calls an endpoint that has no typed method? In the Anthropic Go SDK they do: request options (`RequestOptions`) set on the client are respected for undocumented endpoints too. The way to make such a call is through the client's HTTP verb methods, including `client.Get` and `client.Post`.

```go
client := anthropic.NewClient(option.WithHeader("X-Some-Header", "custom_header_info"))
var result *http.Response
err := client.Post(context.Background(), "/unspecified", map[string]any{}, &result)
```